**Am I right that Pushwoosh ManyMoney can copy more than just journeys? I'd like to duplicate templates and presets as well.**

You are right. The tool list for Pushwoosh ManyMoney, the Claude marketplace plugin for working on a Pushwoosh project from an AI client, includes six cloning tools. Journeys are covered by `clone_journeys`, and email templates by `clone_email_template`. Two tools deal with presets, namely `clone_push_preset` and `clone_line_preset`. The remaining two are `clone_filter` and `clone_rich_media`. As with the rest of the plugin, its listing says these actions run under your own Pushwoosh permissions.